**Questions and answers: reading Claude feature availability correctly**

*What do the availability labels mean?*
Claude features are tracked for the first-party Claude API, Claude Platform on AWS, Amazon Bedrock, Google Cloud Vertex AI and Microsoft Foundry. Each feature is marked per platform as GA (generally available), beta, not supported or unconfirmed. One feature can carry different labels on different platforms.

*Is "unconfirmed" another way to say "not supported"?*
No. It means support was not verified in either direction. Token counting is a good case: it is GA on all five platforms in general, yet for Claude Fable 5.2 and Claude Mythos 5.2 on Amazon Bedrock it is unconfirmed.

*Why would a model differ from its platform's label?*
The label describes the platform, while a given model may be served through only one endpoint. Claude Fable 5.2 and Claude Mythos 5.2 reach Bedrock through `bedrock-runtime` and nothing else, so the features missing from that endpoint decide the matter.

*Compaction is in beta on Bedrock. Can I use it with Claude Fable 5.2 there?*
Do not count on the on-demand, background or keep-tail forms, or on the tool runner compaction helper. Anthropic's docs list none of these for Claude Fable 5.2 or Claude Mythos 5.2 on Bedrock.

*Does anything similar happen on Microsoft Foundry?*
On Foundry the per-model difference is the hosting option. The two options are Hosted on Anthropic and Hosted on Azure. A team choosing Claude Sonnet 5.6 can pick either one, whereas Claude Opus 5.6 is available only as Hosted on Anthropic.